**Q: Whose examples does Anthropic's Claude Cowork deployment guide use, and do they carry over to other companies?**

The examples in "Deploying Claude across your organization" come from two groups. One is Anthropic's own finance, legal, sales and product teams. The other is customers running Claude Cowork, Anthropic's desktop agent, in production, including Thomson Reuters, Zapier and Jamf.

On whether they carry over, the guide separates the use cases from the lessons behind them: "While the use cases are specific to Anthropic and other enterprises, the best practices and patterns are not." Anthropic adds that it hopes readers find the lessons learned and best practices applicable to their own workflows.